**Q: I've been treating the host list on my vault credential as the agent's firewall. Is that how it works?**

No. In Claude Managed Agents (beta, header `managed-agents-2026-04-01`), `allowed_hosts` under `networking` on an `environment_variable` vault credential decides which requests use the secret. It doesn't decide which requests are allowed. For the agent to reach a domain at all, that domain has to be permitted at the environment level.

A request carrying a substituted secret therefore succeeds only if both levels include the domain: the credential and the environment. At each level, inclusion means either `unrestricted` networking or an explicit entry for the domain in `allowed_hosts`. Covering a host on the credential alone, or on the environment alone, isn't enough.